`sandbox.network.allowedDomains` is the Claude Code setting in which each HTTP hook's host should be listed as of version 2.1.339. That release changed how HTTP hooks are sent in two situations. One is behind a company proxy with the Bash sandbox on. The other is on a self-hosted runner that uses `--proxy-authorization-*` with the Bash sandbox on.